**What should the egress proxy do, and how much IAM does the agent get?**

*Cloud deployment, Claude Code agents, outbound traffic blocked except to a proxy. What's the proxy's job? Can I just give the service account broad rights?*

Keep the rights narrow. In a secured cloud deployment of Claude Code or Agent SDK agents, the agent's service account gets minimal IAM permissions, and sensitive access is routed through the proxy where possible.

The proxy has four jobs on each request path: it validates requests, enforces domain allowlists, injects credentials, and forwards to external APIs. Envoy with its `credential_injector` filter is one example of a proxy for this role. Log all traffic at the proxy as well, so that you have a record for audit purposes.